# Design note: beta Models calls and their types in Go, C#, and Java

In the Claude API SDKs for version `2026-10-21`, a Models request that needs beta headers goes through the beta namespace. The non-beta Models methods have stopped accepting betas. In Go, C#, and Java, moving a call therefore changes the entry point, the parameter type, and the returned type.

**Go** removes the `Betas` field from `ModelGetParams` and `ModelListParams`. The beta list call uses a differently named struct:

```go
page, err := client.Beta.Models.List(ctx, anthropic.BetaModelListParams{
	Betas: []anthropic.AnthropicBeta{beta},
})
```

**C#** keeps the class names and changes the namespace. `ModelRetrieveParams` and `ModelListParams` in `Anthropic.Models.Models` have no `Betas` property, and `client.Beta.Models` expects their namesakes from `Anthropic.Models.Beta.Models`:

```csharp
using Anthropic.Models.Beta.Models;

var page = await client.Beta.Models.List(new ModelListParams { Betas = [beta] });
```

**Java** does the same with packages. In `com.anthropic.models.models`, the two params classes lose `betas()`, and their builders lose `betas` and `addBeta`. The classes to import live in `com.anthropic.models.beta.models`:

```java
import com.anthropic.models.beta.models.ModelListPage;
import com.anthropic.models.beta.models.ModelListParams;

ModelListPage page = client.beta().models().list(ModelListParams.builder()
    .addBeta(beta)
    .build());
```

On the response side, the beta methods describe a model as `BetaModelInfo` and the non-beta methods as `ModelInfo`. A helper function declared with `ModelInfo` should be revisited when its data starts coming from a beta call. The pattern extends to the other SDKs: Python, TypeScript, and Ruby use `client.beta.models`, PHP uses `$client->beta->models`, and Ruby's two result classes are `Anthropic::Beta::BetaModelInfo` and `Anthropic::ModelInfo`.